Revoking access to a Claude artifact won't delete a duplicate that the invited person already placed in their own organization, and for most artifacts even the lowest access level permits that duplication. The same person also uses one of the 50 outside-invitation spots allowed per artifact. Both points apply to a colleague from another organization under your parent organization, an invitation type in beta on Enterprise plans, because Claude counts that colleague as an outside invitee.